Job handling is covered by tools named `wait_for_job`, `list_jobs` and `cancel_job`. Drive and project access goes through `search_drive`, `list_folders`, `get_drive_info`, `list_projects` and `get_project`, and the same tool list also holds `open_descript`, `report_upload_status` and `send_feedback`. All of these tools are published on the Claude marketplace page for the video and podcast editor Descript, a plugin directed from Claude.